`config.txt` is the configuration file for the demo in the Zoom plugin's Linux Meeting SDK guide, and it sits in the `demo` folder. It has eight keys. Four carry meeting details and tokens: `meeting_number`, `token` (the JWT), `meeting_password` and `recording_token`. The other four are raw-data flags whose values are "true" or "false".

```
meeting_number: "1234567890"
token: "YOUR_JWT_TOKEN"
meeting_password: "password123"
recording_token: ""
GetVideoRawData: "true"
GetAudioRawData: "true"
SendVideoRawData: "false"
SendAudioRawData: "false"
```